**Last check cost more than I'd like. Options?**

*I assumed the only brake on risk detection in self-hosted Claude Managed Agents was the $2,000 daily limit, and we're nowhere near it. Do we just have to accept the cost?*

No, the daily limit isn't your only control. An administrator can select fewer agents for risk detection to review, and that is the way to lower spend when you're far below the $2,000 USD limit. Each review is a Claude Haiku 5.5 call billed by your server's inference provider, so narrowing the set of reviewed agents cuts down the work that you pay for. After changing the selection, an administrator can look at the **Risk detection** page, which shows the cost of the last completed check.